**Keeping the same value does not get a renewal through**

Renewing an attestation without changing its value may seem harmless, yet claude.ai's Security posture page blocks it just as it blocks a switch to a different value when an unseen comment is at risk. The save could delete that comment, so the page stops it on purpose. This outcome is a refused save. It alters nothing on the attestation, and no activity for it is recorded in the Activity Feed.